The person who manages DNS at a tutoring company is on leave, and the team wants to release a new essay-feedback app this week. Its homepage and its sign-in return address sit on two different company domains, both verified for earlier products.

No DNS work is needed. The app uses Linked billing, a beta feature of Claude Platform OAuth that lets customers link organizations and pay for the app's Claude usage. A domain stays proven once the organization has proven it, and it covers its subdomains. When already proven domains cover the homepage and every redirect URI that isn't local (`localhost`, `127.0.0.1`, or `[::1]`), publishing skips **Prove your domain**. The redirect URIs then don't have to be on the homepage's domain, so the two-domain layout can stay. Client authentication must still be set up before publishing.